The fingerprint command for your own server certificate replaces both the Helm and the Docker Compose commands on a Claude Enterprise MCP tunnel install (release 3.0.0 or later), however that install was deployed. Find the `ca.crt` of the certificate authority (CA) that signed the install's deployed `tls.crt`, bearing in mind that it might not be your newest CA. Change to the directory holding that file and run:

```bash
openssl x509 -in ca.crt -noout -fingerprint -sha256 | cut -d= -f2 | tr -d : | tr A-F a-f
```

It prints the SHA-256 fingerprint of that CA.